An interest group in the Model Context Protocol (MCP) project exists to identify and discuss a problem. It produces problem statements, use cases, recommendations, and input to working groups and to Specification Enhancement Proposals (SEPs). Facilitators lead an interest group, and the group is ongoing for as long as its topic remains relevant. Security is one example of an MCP interest group.